**Worked Example: Claude Debugs an Expired-Token Login Error**

Anthropic's coding solutions page (claude.com/solutions/coding), which bills Claude as "Leading AI for developers" and as "the not-so-secret advantage for world class engineering teams and software companies," includes an illustrative debugging session. The demo follows Claude from an authentication error to a tested fix.

**1. Read the relevant code.** Claude says it will investigate the auth error and examines three files:

```
src/services/authService.js
src/components/Login.jsx
src/store/authSlice.js
```

**2. Reproduce the failure.** Running the login flow surfaces this error:

```
401 Unauthorized: Token expired
```

**3. Identify the root cause.** Claude reports three problems. The token refresh mechanism does not handle expired tokens correctly, the refresh token is missing from the request header, and error handling for 401 responses is improper.

**4. Change the code.** Two edits follow: `authService.js` receives proper refresh logic, and the request interceptor is updated to handle 401 responses.

**5. Test the fix.** The demo shows three passing checks: login succeeds, token refresh works, and redirection on expired tokens happens properly. Claude closes by reporting that the login flow now properly handles token expiration.

Reading files, running a flow and editing code are the kinds of actions that Anthropic attributes on the same page to Claude Code, its agentic coding product. Anthropic describes Claude Code as bringing the Fable 5.1 model to the terminal, with deep codebase awareness and the ability to edit files and run commands directly in the developer's environment.